Claude Managed Agents on Claude Platform on AWS is the deployment option in which Anthropic operates the service and processes the data. Access and billing run through the customer's AWS account, and usage counts toward the customer's AWS commitments. Anthropic calls it the right fit for teams that want the full Claude Platform, with new features typically available the day they launch.